**A sync that loses replies sent just before the hour**

Every hour, a city transit authority's job asks for Claude Code conversations active since its last run. Replies sent moments before a run sometimes never arrive, and no error is logged.

The job polls the Compliance API's local session list (Claude Enterprise, scope `read:compliance_user_data`) with `updated_at.gte` set to exactly the previous run's time. New calls become queryable only after a short processing delay. If a session's last call was still indexing, the bound moves past it and no later run returns that session. The loss is silent and permanent.

The fix is to overlap windows by starting a few minutes before the previous run's start time. After a run that began at 15:00:

```bash
curl --fail-with-body -sS -G \
  "https://api.anthropic.com/v1/compliance/apps/sessions/local" \
  -H "x-api-key: $ANTHROPIC_COMPLIANCE_ACCESS_KEY" \
  -H "anthropic-version: 2026-10-21" \
  --data-urlencode "updated_at.gte=2026-07-09T14:55:00Z"
```

The repeats that this overlap produces are deduplicated on `id`.